**Q: Claude Tag answered me in a thread. My teammate says our follow-ups get dropped unless we tag it again each time. Is she right?**

She isn't. Once Claude Tag has joined a thread, every reply posted in that thread reaches it without another @-mention. You can keep the conversation going there with plain messages, and so can your teammate.

The exception is a quieted thread. Quieting a single thread is one of the controls for reducing how much Claude replies on its own, and it turns off Claude's unprompted replies in that thread. If untagged follow-ups in a thread Claude already joined are going unanswered, consider whether the thread was quieted.